Thinking blocks from earlier turns, which hold Claude's past reasoning, are recommended but not required on a later user turn in the Claude API. The API keeps or strips them according to the model, and it bills only those that it keeps. Omitting earlier turns' thinking is allowed outside a tool loop, with one restriction: a block that sits between two blocks you keep can't be left out.